**`McpServerProvenance.source` values (TypeScript Agent SDK)**

`source` on `McpServerProvenance` (Agent SDK v0.3.274 or later) says where an MCP server's definition came from. It holds `sdk`, `plugin`, or a configuration scope. The configuration scopes are `user`, `project`, `local`, `dynamic`, `managed`, `enterprise`, `claudeai` and `agent`. This set is open, so other values can appear. An application must treat any value it doesn't recognize as a configured source and never as `sdk`.

```typescript
function isInProcess(server: McpServerProvenance): boolean {
  return server.source === "sdk";
}
```